**Porting notes: adding a thinking budget to an extraction prompt on Claude Mythos Preview**

An invoice-extraction job was written with no thinking. It forces one tool, tunes sampling, and prefills the start of the reply. The team wants to try extended thinking, which sets thinking type `"enabled"` and a fixed `budget_tokens`.

Claude Mythos Preview allows the experiment. It accepts extended thinking, adaptive thinking and effort. The model support table marks extended thinking as deprecated on Claude Opus 4.6 and Claude Sonnet 4.6 but places no such mark on Mythos Preview, although the feature as a whole is deprecated.

Each existing technique needs a second look:

| Technique | Under extended thinking |
| --- | --- |
| Forcing a tool through `tool_choice` | Not available, since only `auto` and `none` are allowed |
| Tuned `temperature`, `top_p` or `top_k` | Limited while thinking is on |
| Prefilled reply | Served with thinking off, on models that accept prefill |
| Stripping thinking blocks before returning tool results | Thinking turns off if the final assistant turn no longer starts with a thinking block |

The last two rows are the harder ones to notice, because the API still serves the request. Claude thinks at the start of an assistant turn only when that turn isn't prefilled, and the request's final assistant turn has to lead with its thinking block.

Response handling needs no special branch. A parser built for adaptive thinking meets the same rules for thinking blocks, display and streaming, and billing follows the same rules too. The rules for thinking with tool use govern the job's tool loop under extended thinking as well.